A developer building a recipe assistant has sent Claude one question from a short Ruby script and printed the answer. She wants to know what to study before adding more to the app. Her working request looks like this:

```ruby
require "anthropic"

client = Anthropic::Client.new

message = client.messages.create(
  model: Anthropic::Model::CLAUDE_OPUS_5_6,
  max_tokens: 1000,
  messages: [
    { role: "user", content: "What can I cook with lentils and spinach?" }
  ]
)
```

That Ruby SDK call, `client.messages.create`, already uses the Messages API. On Claude Platform, the recommended topic after a first Claude API call is the set of Messages API patterns, since every Claude integration relies on them. The guide titled "Using the Messages API" teaches them, including multi-turn conversations, system prompts and stop reasons. Comparing models, browsing features, client SDK references and authentication options are suggested afterward, once she is comfortable with these basics.